Creating a matter does not make it the active one in the ai-governance-legal plugin of Anthropic's claude-for-legal repository, because Claude is instructed to ask the user about switching and not to switch automatically. By the time that question comes, the intake is done, `matter.md` has been written, `history.md` contains one "Opened" entry and an empty `notes.md` exists. This sequence ends the matter-workspace skill's `new <slug>` subcommand.